**Two `claude_code.assistant_response` events, same `request_id`. Is my collector double-sending?**

Check `tool_use_id` before deduplicating, because this can be expected. Claude Code (v2.1.332 or later) logs an `assistant_response` event with a `tool_use_id` when Claude sends the user a message by calling a tool such as `SendUserMessage`. On that event, `request_id` is the ID of the API response that contained the tool call.

If the same API response also contained text, Claude Code logs a text-reply event too, with no `tool_use_id`, and both events share one `request_id`. They hold different content, so `request_id` alone is not a unique key for this event type.